**Q: Custom classifier for Claude Approvals: where does the file go, and what do I call it in a rule?**

Create a folder under `.claude/classifiers/` and save a file named `def.yml` in it. That file holds the question for the Claude model and the answers it can pick from. The folder's name may use lower-case letters, digits, and `_`, and it becomes the classifier's name:

```
.claude/classifiers/change_risk/def.yml
```

In a rule in `.claude/approvals.yml`, put `repo/` in front of the folder name. The folder `change_risk` is written `repo/change_risk`, as in `"repo/change_risk = low"`. The folder belongs on your repository's default branch. Claude Approvals, which decides who has to approve a pull request, is in public beta on Team and Enterprise plans.